**For version drift in the macOS Zoom Meeting SDK, comparing the API reference for renames is the whole job, right?**

It is one of two steps, and the comparison is wider than renames. The macOS troubleshooting guide in the Zoom plugin, found at `partner-built/zoom-plugin` in the `anthropics/knowledge-work-plugins` repository, recommends comparing the API reference map for interfaces that were renamed and also for interfaces that are newly required. Its other recommendation for version drift is to re-run feature-level tests on four modules: breakout, share, annotation and AI companion. The guide lists the testing step first and the reference comparison second.